**For our dashboard I want to label why a Managed Agents session went quiet. How many reasons are there?**

Four. Each `session.status_idle` event in Claude Managed Agents has a `stop_reason.type`, and your labels can map directly onto its values:

- `end_turn` is normal completion.
- `requires_action` says the agent is waiting on a client-side event, such as a tool confirmation or a custom tool result.
- `budget_reached` says the session hit its spend cap and paused until its `budget` is changed or removed.
- `retries_exhausted` is a terminal failure.

Termination isn't in this list because it arrives as a separate event type, `session.status_terminated`. A self-hosted session showing `requires_action` with no pending tool call deserves its own label, since that indicates a failed worker.